**`read_confidence`**

`read_confidence` is a value set during the floor-view setup in Claude for Manufacturing's `daily-production-report` skill, after each floor-plan label has been marked `clear` or `unsure`. It is `clean` when all labels are `clear` and `partial` when some are `unsure`, in which case those are listed. It is `poor` when more than a quarter of the machines are `unsure` or the text is unreadable at normal size. On `poor`, the skill tells Claude to stop and request a clearer plan or a larger export, never guessing labels. The quarter is a starting cutoff, not a value set by the plant.